**Q: How good does Anthropic think AI has become at hacking, and how long before attackers have the same ability?**

Anthropic's cybersecurity solutions page on claude.com states that frontier AI models have surpassed all but the most skilled humans at finding and exploiting software vulnerabilities. The claim covers both halves of the work: locating a flaw and taking advantage of it. As for timing, Anthropic wrote that it expects these capabilities to proliferate across AI models "within months" and to become widely accessible to everyone. It names attackers explicitly as part of that group. The timeline is Anthropic's own expectation at the time of writing, offered as a forecast.